**Existing MCP servers and clients keep working**

An existing Model Context Protocol (MCP) server can publish no discovery document at all and still be reached normally, with runtime discovery taking place over a standard connection. In the same way, a client may disregard any such document and rely on the endpoints it was configured with. Core messages and connection flows stay as they are in both cases. This is the compatibility position that SEP-2127, created on 2026-01-21 and now a Final historical record, states for its optional extension, MCP Server Cards.